An IT support analyst is handed a deck that stopped opening after someone hand-edited a slide to add a logo.

A likely place to look is the slide's relationships file. The PowerPoint XML Reference in the pitch-deck skill of the Pitch Agent plugin (GitHub repository anthropics/financial-services) warns that invalid XML or missing relationships can corrupt the entire file. An embedded image needs an entry in `ppt/slides/_rels/slideN.xml.rels`:

```xml
<Relationship Id="rIdLogo" 
  Type="http://schemas.openxmlformats.org/officeDocument/2006/relationships/image" 
  Target="../media/logo.png"/>
```

The picture on the slide refers to that entry by ID:

```xml
<a:blip r:embed="rIdLogo"/>
```

The relationship's `Id` has to match the `r:embed` value, and its `Target` names the image file, here `../media/logo.png`. She compares the two values and confirms the entry exists. The same reference says to insert images with python-pptx and always to edit a backup copy, never the original file.